`--json` switches the `axt-verify` report to one JSON object per line while keeping the same content. For the Access Transparency transparency log (beta), that report gives your origin, the tree size and root hash of the checkpoint that was verified, the tree size from which the append-only check started, and event counts for four outcomes: Verified, Pending, Not logged and Failed. An event counts as Verified when a leaf (log entry) rebuilt from the served event is committed at that event's index in the signed log.